**Ledger walk-through: one billing cycle with two credit balances in the Claude Console**

Follow a Claude Console organization linked to a monthly Claude Max plan. It holds two kinds of Claude API credit. *Included credits* come with the subscription, at $100 USD per cycle on Max. *Purchased credits* are bought separately, and this organization has $40 USD of them. Auto-reload, which tops up the purchased balance at a chosen threshold, is turned on.

| Event | Included | Purchased |
| --- | --- | --- |
| Plan payment is processed, and credits arrive shortly after | $100 | $40 |
| $70 of Claude API usage | $30 | $40 |
| $10 more of Claude API usage | $20 | $40 |
| Billing cycle ends | $20 expires | $40 |
| Next payment is processed | $100 | $40 |

**Why the purchased column never moves.** Covered usage consumes included credits first. Had usage reached $110, the last $10 would have come from the purchased balance.

**Why the final row shows $100 and not $120.** Unused included credits expire at the end of the billing cycle and don't roll over. On an annual plan, both the refresh and the expiry happen monthly.

**What auto-reload watches.** It reads only the right-hand column. When the purchased balance reaches the threshold, a reload occurs, even if the left-hand column still shows credits.

**How to check the real numbers.** The Console Billing page at `platform.claude.com/spending/billing` has a **Promotional credits** section showing the included amount and its expiry date.